# Refactoring note: deleting a home-made retry wrapper around Claude API calls in Rust

A small tool that tags support tickets wrapped each Claude API request in a `for` loop with a sleep, trying again whenever the call returned `Err`. The refactor removed that loop. The Rust SDK (the `anthropic` crate, in beta) already retries failed requests, so the wrapper repeated work that the client does.

What remained was deciding how to report an error that does reach the caller. The loop gave way to one `match`:

```rust
use anthropic::{ApiErrorKind, CallError};

match client.messages().create(params).await {
    Ok(message) => println!("{}", message.text()),
    Err(CallError::Api(error)) if error.kind() == ApiErrorKind::RateLimit => {
        eprintln!("Rate limited: {error}");
    }
    Err(CallError::Timeout(error)) => eprintln!("Timed out: {error}"),
    Err(error) => return Err(error.into()),
}
```

The four arms map to four outcomes. Success prints the reply text. An API error whose kind is `RateLimit` is reported through a match guard. A timeout has its own `CallError` variant and needs no guard. Everything else is converted with `.into()` and handed up to the calling function.

The guard uses the broader of two ways to identify an API error: `error.kind()` yields an `ApiErrorKind`, which is a category. The tool has no need for more detail today. Should it ever need to treat one failure separately, such as `anthropic::error::ErrorCode::EnforcedSpendLimitReached`, the narrower `error.error_code()` is the method for that, and it fits into a guard on another `CallError::Api` arm.